A contractor is writing his first script against a client's monitoring account and needs to know where to send calls and how to identify himself. The client uses Datadog. The endpoint reference of the datadog-api skill, in Anthropic's claude-tag-plugins repository, says that all Datadog REST API requests go to `${DD_API}`, for example `https://api.datadoghq.com` for the US1 site, with these headers:

```
DD-API-KEY: ${DD_API_KEY}
DD-APPLICATION-KEY: ${DD_APP_KEY}      # required for nearly all endpoints below
Content-Type: application/json          # on any request with a body
```

The application key is required for nearly all endpoints in the reference, and the content type belongs on any request that carries a body. He should first ask which site the client's organization uses. An organization not on US1 substitutes its own: `us3.`, `us5.`, `datadoghq.eu`, `ap1.`, `ap2.` or `ddog-gov.com`.